In the Anthropic CLI, `ant apply` reads Claude Platform resources from version-controlled files, and five things characterize how it works. Each resource kind has its own defined file layout. The command infers which kind a given file represents. Files can refer to one another by path. A file named `claude-lock.json` is part of the workflow. A setup for continuous integration (CI) is documented as well.